**Read the file, post to Entra, check the status, return the token**

Four steps give Python code in an Azure Kubernetes Service (AKS) pod the Microsoft Entra token it needs for the Claude API. The webhook-injected variables supply the token file, tenant ID and managed identity client ID, while `<APP_ID>` stands for the audience app registration's client ID.

```python
import os
from pathlib import Path

import requests


def get_entra_token() -> str:
    federated_token = Path(os.environ["AZURE_FEDERATED_TOKEN_FILE"]).read_text()
    url = f"https://login.microsoftonline.com/{os.environ['AZURE_TENANT_ID']}/oauth2/v2.0/token"
    response = requests.post(
        url,
        data={
            "grant_type": "client_credentials",
            "client_id": os.environ["AZURE_CLIENT_ID"],
            "client_assertion_type": "urn:ietf:params:oauth:client-assertion-type:jwt-bearer",
            "client_assertion": federated_token,
            "scope": "api://<APP_ID>/.default",
        },
        timeout=5,
    )
    response.raise_for_status()
    return response.json()["access_token"]
```

A function of this shape is what the Anthropic Python SDK accepts as `identity_token_provider`.